**Q: I'm starting a native Win32 app with the Zoom Video SDK and don't want SDK calls scattered through my dialog code. Is there a suggested way to organize it?**

Yes. The Win32 pattern in the Zoom plugin's UI Integration Guide for Zoom Video SDK Windows (anthropics/knowledge-work-plugins) collects them in a native C++ class, `ZoomSDKManager`. It holds private pointers to the SDK object, the session and a custom delegate that receives callbacks. Its public methods initialize the SDK, join a session, start video, start a preview and subscribe to remote video.

```cpp
// ZoomSDKManager.h
class ZoomSDKManager {
private:
    IZoomVideoSDK* m_pZoomSDK;
    IZoomVideoSDKSession* m_pSession;
    CustomZoomDelegate* m_pDelegate;
    
public:
    bool Initialize();
    bool JoinSession(const std::string& name, const std::string& token, ...);
    bool StartVideo();
    bool StartVideoPreview(HWND hwnd);  // Canvas API!
    bool SubscribeRemoteVideo(HWND hwnd, const std::string& userId);
};
```

The last two methods take an `HWND`, the window handle that the SDK renders into.